How much authority should an agent start with? "Less than you think it can handle" is the answer from the team at health insurer Curative. In the company's own case, every proposed rate above the template first went into a queue for human approval. Those limits were relaxed step by step and for more deterministic decisions, after which a rate reviewer agent was added, with anything it does not clear still going to CEO Fred Turner. The agent that went through this progression is Gwen, which negotiates provider contracts on Claude.